A beta that your clients send can be turned away once self-hosted Claude Managed Agents is back on an older release. The affected versions are 0.17.0 and everything before it. If you're returning to one of them, use the time when the clients aren't running to take `self-hosted-2026-12-01` out of them.